**How does the supplier-quote-request skill in the Claude for Manufacturing plugin lay out the cover emails for an RFQ, and what happens if one isn't ready to go?**

Step 9 of the skill calls for one draft per supplier, addressed to that supplier alone and run through the outbound check. Each draft sits between its own delimiters:

```
=== SUPPLIER EMAIL — SENDABLE — <supplier> ===
```

When something holds a draft, `HELD` takes the place of `SENDABLE`. The listed reasons are no address on file, no response date, an unverified revision, or an undecided approval. A condition that holds every draft is stated once above them, while each draft keeps a short held line and its own conditions. `HELD` is reserved for emails; the RFQ (request for quotation) package itself keeps its `SENDABLE` delimiter.